**One place for every worktree preference**

Priya leads a mobile team that runs several Claude Code tasks in parallel, each in its own separate checkout of the repository. She keeps a sticky note of things to fix by hand in every new copy and wonders whether some of those choices can be written down once.

The `worktree` key in Claude Code's `settings.json` is where they go. It controls how Claude Code creates and manages git worktrees (extra working copies of one repository) for four things: the `--worktree` flag, the `EnterWorktree` tool, isolated subagents, and background sessions.

The value is an object, unset by default, with five sub-keys:

- `baseRef`: which ref new worktrees branch from
- `symlinkDirectories`: directories linked from the main repository
- `sparsePaths`: directories to check out
- `bgIsolation`: how background sessions isolate edits
- `location`: the worktree folder for Claude Desktop SSH sessions, read only by the desktop app